A developer at a furniture importer is writing internal notes on the software his team uses with Claude. For each integration he records the exact names of the tools it exposes, so that coworkers can recognize them later. He has reached the entry for the company's warehouse connection.

That connection is ShipHero MCP, a plugin in the Claude marketplace on claude.com that links Claude to a ShipHero account through the ShipHero Public API. Its listing names six tools, all beginning with the prefix `shiphero_`:

```
shiphero_mcp_instructions
shiphero_mutation_execute
shiphero_query_execute
shiphero_schema_describe
shiphero_schema_search
shiphero_schema_validate
```

He can group them by name for his notes. One is an instructions tool, `shiphero_mcp_instructions`. Two end in `_execute`, one for queries and one for mutations. The remaining three start with `shiphero_schema_` and end in `describe`, `search` and `validate`.